**Keeping secrets away from commands that an agent runs**

Lena's build agent, written with the Claude Agent SDK for TypeScript, runs shell commands in a sandbox. Her wrapper script unsets token variables and moves a credentials file aside before every run. One command, however, still needs to authenticate against her package registry.

The `sandbox.credentials` setting covers both needs. Version 0.3.187 added `sandbox.credentials` to the SDK settings types for configuring credential file and environment variable denial in sandboxed commands. That is the job her wrapper script was doing by hand.

Version 0.3.199 extended the same settings types with `mode:"mask"` and a per-credential `injectHosts`, for injecting masked credentials into sandboxed commands. Lena configures denial for the secrets that commands should not get, and uses `mode:"mask"` with `injectHosts` on the registry credential. The denial types need 0.3.187 or later, and the masking types need 0.3.199 or later.